**How the prompt cache TTL is refreshed and measured**

TTL is the minimum lifetime of an entry in the Claude prompt cache, 5 minutes by default. Each use of the cached content refreshes it. The clock runs from the start of the request that writes or reads the entry, not from the end of the response, so a follow-up request has the lifetime minus the generation time in which to reuse the cache. Anthropic also offers a 1-hour TTL for cases where 5 minutes is too short, such as long responses that may delay the next request past expiry.